**My understanding is that when Claude redlines a sentence with the docx skill, it should mark just the words that differ and leave the rest alone. Correct?**

Correct. The docx skill calls this principle "Minimal, Precise Edits": tracked changes should mark only the text that actually changes. Its stated reason is that repeating unchanged text makes edits harder to review and appears unprofessional. To follow it, Claude breaks each replacement into four parts:

```
[unchanged text] + [deletion] + [insertion] + [unchanged text]
```

Only the two middle parts are marked as tracked changes, and the text on either side stays as it was. The principle belongs to the skill's redlining workflow for reviewing Word documents, shown in Anthropic's November 2025 article "How to create Skills: Key steps, limitations, and examples".